Creating a group through Zoom's SCIM2 endpoints takes a POST request, and the operation's identifier (its operation ID) is `groupScim2Create`. Listing groups takes a GET request, identified as `groupSCIM2List`. Both share one path in the Zoom SCIM2 API, so the calls are `POST /scim2/Groups` and `GET /scim2/Groups`, as listed by the Zoom Plugin for Claude in Anthropic's knowledge-work-plugins repository.

```
POST /scim2/Groups
GET  /scim2/Groups
```